**When local tests pass and the deployed app fails**

Suppose a chatbot builds spreadsheets correctly on a developer's machine, yet identical tests against the copy hosted on AWS Amplify return nothing. The request completes, the data never shows up, and the failure is silent. This scenario, used as the example in the Claude with Amazon Bedrock course, is a production-only error, meaning a fault that development testing does not reveal. It is the problem that automated debugging with Claude is meant to address.